"If AI touched it, is it still mine?" A creator who wants a better answer to that question can turn to Claude Academy, where the course AI Fluency for Creative Work calls it the authenticity question. The lesson that takes it up is The Creative Value Lens, which examines how authenticity relates to the value of creative work across Expression, Connection and Distinctiveness.